An output validation error can take the place of a successful tool result in v2 of the MCP TypeScript SDK. It happens when the tool has declared the shape of its output but the result lacks matching `structuredContent`. A tool that sometimes answers with Markdown text only would run into this. Anthropic's mcp-builder skill therefore tells developers, in its SDK v2 guide for Node/TypeScript servers, to reserve the declaration for tools that always output JSON. That declaration is `outputSchema`.